**Anything to check in a long-running agent that clears old tool results, before I point it at Claude Sonnet 5.6?**

Check when it saves what it needs. Context editing, a beta feature, can clear old tool results from a conversation. Claude Sonnet 5.5 gets a warning before that happens, and Claude Sonnet 5.6 doesn't.

An agent that relied on the warning as its cue to record findings can lose them after the move, and the API returns no error when this happens. Take an agent that reads test output early in a session and uses it many turns later: verify that on Claude Sonnet 5.6 it saves those results in time, before context editing clears them.